"The new operating model" is a chapter of Anthropic's guide "The AI investment firm". It compares the same working day before and after Claude takes on routine work. Anthropic says that the day of any team in a financial firm includes both routine work and decisions that need human input. Before AI, people had to handle both. Now, according to the chapter, Claude can take on the routine work while people concentrate on decision-making and on work that requires judgment.